An auction house scores its Claude-powered lot-description writer with a script that saves results under `qa/runs/`. The script logs the transcript from one call, then makes a second call to collect token counts. A new hire wonders which part must change before automated tuning begins.

For an eval hill-climbing loop (rerunning a fixed eval after each change), the folder can stay. A results directory and layout from a prior eval is kept, and `.claude/hillclimb/<flow-name>/` is the default only for a fresh start. The second call is the problem. Whatever the layout, each run must produce, for every case, the full transcript, `model`, `usage` and the grade dict, all from the same model call. The new hire leaves `qa/runs/` in place and changes the script to capture those four items from one call.